**Migration note: taking a Resumable Messages workload to a cloud platform**

An application that resumes turns on the Claude API can move to several other platforms, since Resumable Messages is in beta on all of the following:

- Amazon Bedrock
- Amazon Bedrock (bedrock-runtime)
- Claude Platform on AWS
- Claude Models on Google Cloud (Anthropic managed)
- Claude Models on Google Cloud (Google managed)
- Microsoft Foundry

**Moving to Bedrock.** Neither Bedrock option offers the feature in AWS GovCloud. On bedrock-runtime, the calls must go through InvokeModel, because Converse does not support Resumable Messages.

**Moving to Google managed.** Claude Models on Google Cloud (Google managed) adds two possible causes of an extra prompt cache write. One is the order of the JSON fields in a request. The other is a change to `max_tokens`, a setting whose name varies with the SDK language:

| Language | Name |
|---|---|
| PHP | `maxTokens` |
| Java | `.maxTokens()` |
| C# | `MaxTokens` |
| Go | `MaxTokens` |

If the existing code adjusts that value from one request of a turn to the next, or assembles the request body in a varying order, include possible repeat cache writes in the estimate for this platform.

**Redoing the cost estimate.** With Resumable Messages, each request served for a turn is billed, retries included. Take the rates from cloud platform pricing for the destination platform instead of carrying over the figures from model pricing that the Claude API estimate used.